# Decision Guide: Getting Configuration onto Claude Desktop on 3P Devices

Claude Desktop on 3P runs the Claude desktop app against a third-party inference provider. How its settings reach devices should be settled early.

**Enterprise Admin Console: evaluate it first.** There is no server to run and no profile to push per change. It provides SSO, SCIM, per-group policies, and Claude in Chrome. In exchange, users hold an Anthropic account for sign-in, and the inference connection applies organization-wide. Every launch needs `api.anthropic.com`; until that host is reachable, the app cannot connect to your provider. Sign-in also needs `claude.ai`, `hcaptcha.com`, and `*.hcaptcha.com`.

**MDM profile.** Getting the configuration does not require `api.anthropic.com`, and signing in does not require an Anthropic account, although other features can use that host. Different groups need separate profiles, and every change is a new push. When another team owns MDM, agree on how quickly it can deploy.

**Bootstrap server.** You host and operate it. If it is unreachable at launch, the app has no inference provider until the server recovers, so use multiple replicas or regions.

**Your own tool.** Maintenance and versioning fall to you, and users can edit any settings it writes to the local configuration file.

**Whichever you pick,** deliver the main configuration one way per device. On Claude Desktop 2.37337.0 or later, signing in to any organization that uses the console can move a device off a managed profile. Set `deploymentMode` to `3p` in the profile to prevent it; devices before 4.16336.0 also need `disableDeploymentModeChooser`. Setting `forceLoginOrgUUID` allows only your organization and works alongside the console.